Verifying what an AI agent does, granting only the minimum necessary permissions, and containing damage when a compromise occurs are the three functions Anthropic attributes to its agent security framework for regulated industries. Healthcare, finance, and government are included in the industries it has in mind. The framework is described in "Zero Trust for AI agents," a guide that Anthropic says gives no legal, compliance, or security assurance for any particular environment.